**Batch results as a streamed `.jsonl` file**

The output of a Claude API Message Batch, which is a set of Message creation requests sent together, is delivered as a stream in `.jsonl` file format. A developer who wants those results identifies the batch by its `message_batch_id` and calls the endpoint that the beta reference names Retrieve Message Batch results: `GET /v1/messages/batches/{message_batch_id}/results`.